**Keeping session history without changing `server.py`**

Teams who want conversations to survive pod recycling in the Claude Agent SDK Kubernetes hosting cookbook, and who prefer to leave `server.py` untouched, have one route with a known trade-off: every session ends up bound to a volume in a single zone. The approach swaps the pod's local disk at `/data` for persistent storage and has the gateway attach that same storage again whenever the session comes back. The Kubernetes object used for this is a PersistentVolumeClaim.